**True or false? Five statements about Claude, checked**

**1. "Anthropic's list of model strengths covers only technical skills."**
False. Honesty appears on the list of things that current Claude models excel at. The latest of those models are Claude Fable 5.2, Claude Opus 5.6, Claude Sonnet 5.6 and Claude Haiku 5.5.

**2. "Programming help and multi-step thinking are among those strengths."**
True. Coding and reasoning are both named as areas of excellence for current models. The individual descriptions add emphasis: Claude Opus 5.6 is for long-running agentic coding and knowledge work, and Claude Fable 5.2 is for demanding reasoning and long-horizon agentic work.

**3. "You must write code against the Claude API just to have a conversation with Claude."**
False. Anyone looking to chat with Claude can visit claude.ai. The Claude API is for developers who want to integrate Claude into their own applications.

**4. "A first Claude API call is a matter of minutes."**
True, if you follow the Claude Platform Quickstart. Found at platform.claude.com/docs/en/get-started, it shows how to make that first call in minutes.

**5. "The support team is the only place to bring a question about Claude."**
False. Anthropic points to two contacts. One is the support team, reached at support.claude.com. The other is the Discord community at anthropic.com/discord.

**Exercise.** A student wants to ask Claude about a failing sorting function tonight, then build her own debugging helper next week. Which resource serves each goal?

*Answer:* claude.ai handles tonight's conversation, and the Quickstart gets next week's project to its first API call.